Developers on Debian, Fedora, RHEL, or Alpine who prefer a package manager for installing Claude Code have that option. The recommended method on Linux is the native install command, `curl -fsSL https://claude.ai/install.sh | bash`, but on those four distributions Claude Code can also be installed with apt, dnf, or apk.